**The `compaction` parameter and async tools**

The `compaction` parameter requests compaction on demand in the Claude Messages API, and it isn't available with async tools. If `messages` holds a running result (sent while a call is still running) or a late result (sent later for an earlier call), a request that sets `compaction` returns a 400 error. That holds even after every call has ended. Compaction at a token threshold is supported, because the `compact_20260112` edit isn't the `compaction` parameter.